**Move to project** in the desktop app's session menu can move a local Claude Code session into a project as a thread; use it if it appears there or in the **Move** submenu. The app archives the original, so if the session has a worktree, first take care of keeping its uncommitted changes. The app can leave the original open if part of it couldn't be moved. Deleting the thread or project doesn't delete the original session. Projects are in public beta, and Enterprise plans don't have **Move to project**.